Two samples from the same patient sit in a cancer genomics analyst's folder, one from the tumor and one from healthy tissue. He needs the mutations that appear in the tumor, annotated.

Comparing a tumor with its matched normal is somatic variant calling. In nf-core/sarek 3.7.1, according to Anthropic's Bio-Research plugin, it uses `--tools mutect2,strelka,snpeff` alongside the usual input, output and genome options:

```bash
nextflow run nf-core/sarek -r 3.7.1 -profile docker \
    --input samplesheet.csv --outdir results --genome GRCh38 \
    --tools mutect2,strelka,snpeff
```

The list runs two somatic callers, `mutect2` (GATK Mutect2) and `strelka` (Strelka2 somatic), and then `snpeff` for functional annotation. The analyst points `--input` at a samplesheet containing both samples and finds the output under `results`.